**Can't remove a folder from my Claude Desktop Code tab session. Now what?**

The fix depends on the cause.

If **Remove folder** (Claude Desktop v18.57950.1 or later) fails because the folder sits inside another added folder, remove the outer folder first and the inner one second.

For any other case, such as the project folder or a cloud session's repository, check whether the session's saved environment lists the folder under **Folders**, and remove it there if so. Then start a new session that includes neither that folder nor any folder containing it.

Claude may still reach a removed folder through a parent folder in the session, the `permissions.additionalDirectories` setting, or Auto or Bypass permissions mode.